**Choosing a UI layout for the claude-quickstarts Customer Support Agent**

A chat-only interface, a left sidebar, a right sidebar and the full UI are the four ways to run the Customer Support Agent's dev server in anthropics/claude-quickstarts. According to the repository's CLAUDE.md, each has its own script:

```bash
npm run dev:chat
npm run dev:left
npm run dev:right
npm run dev
```

Dependencies come from `npm install`, and linting uses `npm run lint`. Building the full UI uses `npm run build`; package.json holds the scripts for building other variants.